Apollo GraphOS Tools, the hosted MCP server that gives AI coding agents access to Apollo's documentation and the Apollo Connectors specification, requires no authentication and no setup, according to its Claude marketplace listing. The listing says a user just points any MCP-compatible client at the endpoint and starts building. In the marketplace the plugin is titled "GraphOS MCP Tools".